**Q: Checklist for a broken Zoom Contact Center rejoin flow?**

The Zoom plugin's Contact Center troubleshooting guide, "Common Drift and Breaks", gives three verifications in this order:

1. Verify the platform URL/deep link configuration.
2. Verify the admin rejoin settings.
3. Verify the rejoin handler wiring.

These go alongside the likely causes that the guide names for a failing rejoin: a deep link scheme or host mismatch, an unconfigured rejoin URL or web relay page, and app lifecycle hooks or context that were never initialized. The Zoom plugin is a partner-built Claude plugin in the GitHub repository anthropics/knowledge-work-plugins.